**Before I let Claude add or remove Sender Profiles through the Sent connector: those actions can have real side effects like fees, can't they?**

They can, and the Sent connector's listing in the Claude marketplace warns about both directions. Creating a Sender Profile can claim a phone number and can incur registration fees. Deleting a Sender Profile can disconnect WhatsApp and can release the numbers attached to that profile. The listing gives these warnings alongside two other notes: messages sent through the connector go to real recipients, and Claude can reach only the Sent organization and Sender Profile that you authorize.